A subtitle-generation company scopes every IAM statement to workspace ARNs, the identifiers that end in `workspace/wrkspc_...`. Its role allows `Create*` and `List*` on those ARNs, yet the team lead can't ask for higher rate limits in the Claude Console.

The two actions involved on Claude Platform on AWS apply to the account rather than to a workspace:

```text
aws-external-anthropic:ListAccountRateLimitIncreaseRequests
aws-external-anthropic:CreateAccountRateLimitIncreaseRequest
```

A statement limited to workspace ARNs grants neither of them, wildcards included. There are two ways to fix the role. Attaching the `AnthropicFullAccess` managed policy grants both. Alternatively, each action can be allowed in a statement with `"Resource": "*"`. Any other policy, including the other AWS managed policies, can't be assumed to cover them: open its policy document and confirm that each action is allowed by a statement whose resource is `"*"`.